Items B1 and B5 belong to the developability profile, Part B, of Anthropic's binder-gauntlet skill for designed protein binders. B1 lists chemical liabilities together with their solvent exposure and interface membership: deamidation (NG ≫ NS > NT/NN), Asp isomerisation (DG, DS), Asp-Pro, exposed Met/Trp (oxidation), N-X-S/T sequons, free Cys and N-terminal Gln. B5 covers protease exposure, listing the canonical trypsin, chymotrypsin and Asp-N sites that sit in loops with high solvent-accessible surface area (SASA).